System prompts serve as the foundation for character work with Claude. In a role-based application, where Claude answers as a particular persona, the developer uses the system prompt to define two things: the role and the personality. Doing so sets a strong foundation for consistent responses. An enterprise assistant's system prompt might open with the line "You are AcmeBot, the enterprise-grade AI assistant for AcmeTechCo." and then go on to list the assistant's duties and its tone.